**Q: We're pinned to an Anthropic Python SDK release from April 2025 and I can't find the Files API or the code execution tool anywhere. How far do we need to upgrade?**

You need at least version 0.52.0 of the Anthropic Python SDK, released on 2025-05-22. That release added support for the Claude 4 models, the Files API, the code execution tool and the MCP connector, among other things. The April 2025 release, 0.50.0 (2025-04-22), predates all of them. One release sits in between: version 0.51.0, dated 2025-05-07, added web search capabilities for the Claude API. Moving from 0.50.0 to 0.52.0 or later therefore brings in web search as well as the Claude 4 era features.